Member and Maintainer are two rungs of the Model Context Protocol (MCP) contributor ladder in SEP-2148, created on 2026-01-15, and each has its own approval rule. Becoming a Member takes 2 existing Members or higher who come from different organizations, or alternatively 1 Core Maintainer or Lead Maintainer. Becoming a Maintainer takes two things together: a sponsor, who is 1 Maintainer or Core Maintainer, and approval by the Core Maintainers.